**I'm writing our admin runbook for claude.ai. Should "Security Center" and "Security posture" be two separate entries, or am I double counting?**

One entry covers both, because the two names point to a single place in claude.ai Organization settings. "Security posture" is the label you click in the sidebar. "Security Center" is the heading at the top of the page that the click opens.

For the runbook, a step such as "In Organization settings, select Security posture in the sidebar; the page is headed Security Center" keeps readers from thinking that they landed somewhere wrong. Under either name, it is the page that compares your organization's Claude settings with Anthropic's recommended security controls and gives each control a result without changing any setting.